**Tidying up after a price comparison**

Wanjiru buys kitchen supplies for a catering company. Her browsing agent opens several supplier pages side by side, and once a supplier is ruled out she wants that one page shut while the rest stay open. Her engineer asks how the agent says which one to shut.

The browser toolset in the Claude Messages API includes a tool named `close_tab`. Its input is a `BrowserCloseTabInput`, and it closes the tab with the given `tab_id`. The object has a single field:

```
tab_id: string
```

That string names the tab to close. Other browser tools, such as `double_click` and `file_upload`, treat `tab_id` as optional and default to the active tab when it is omitted. In `BrowserCloseTabInput` the field isn't marked optional, so a `close_tab` call for Wanjiru's rejected supplier carries that tab's identifier.